# Troubleshooting Guide: Three Symptoms in the Autonomous Coding Agent Demo

The README for Anthropic's Autonomous Coding Agent Demo (the `autonomous-coding` folder of the anthropics/claude-quickstarts repository) covers three problems. The demo uses the Claude Agent SDK to run an initializer agent in the first session and a coding agent in the sessions after it. Match what you see to one of the cases below.

| Symptom | What is happening | What to do |
|---|---|---|
| "Appears to hang on first run" | The initializer agent is generating 200 detailed test cases, which takes significant time. | Treat it as normal, and watch for `[Tool: ...]` output to confirm the agent is working. |
| "Command blocked by security hook" | The agent tried a command that is not in the allowlist, the list of bash commands it is permitted to run. | If the command is needed, add it to `ALLOWED_COMMANDS` in `security.py`. |
| "API key not set" | The demo needs your Anthropic API key from the shell environment. | Ensure `ANTHROPIC_API_KEY` is exported. |

**Does the symptom call for action?**

A quiet first run does not. The README describes it as normal behavior.

A blocked command may or may not. The README calls it the security system working as intended, so extending the allowlist is a step for cases where the command is needed.

A missing key does. Export the variable in your shell environment:

```bash
export ANTHROPIC_API_KEY='your-api-key-here'
```